**Two agents with separate config folders stop talking**

Sofia runs a planning agent and a build agent on one machine, each with its own configuration folder. The planner sends notes to the builder's session. After an upgrade, the builder began refusing them.

Both use the Claude Agent SDK for TypeScript. Version 0.3.349 changed sessions that meet two conditions: `CLAUDE_CONFIG_DIR` is set, and `settingSources` does not include `'user'`. Such sessions refuse messages from another config directory's sessions, unless `settings` has `crossSessionInbound: 'accept'`.

The builder met both conditions, so Sofia opts in through the `settings` of the receiving session:

```ts
const settings = { crossSessionInbound: 'accept' };
```

With that value in `settings`, the refusal does not apply, and the planner's notes are accepted again. Sessions that should stay closed to other config directories need no change on 0.3.349 or newer.